Wedding planners use a seating-chart assistant while sitting with clients. It gets the tables right, but the pauses drag on and the planners want quicker back-and-forth. The developer hesitates to turn anything down, having run an earlier model near its ceiling to get good results.

On Claude Fable 5, effort (`output_config.effort` in the Messages API) is the primary control for balancing intelligence, latency and cost. Most tasks should start at `high`, the default, with `xhigh` kept for the most capability-sensitive workloads. Dropping to `medium` or `low` fits routine work, tasks that finish but take longer than necessary, and a faster, more interactive style. Lower settings on Claude Fable 5 still perform well and often beat `xhigh` on prior models.

Requests that stay at `high` or `xhigh` need a large `max_tokens`, because that value is a hard limit on thinking plus response text.